# Versions and missing features in the Claude Code VS Code extension

The Claude Code extension for VS Code bundles a copy of Claude Code, and the extension's version number matches the version of the Claude Code it bundles. Reading the extension's version therefore tells you which Claude Code version came with it.

Version matters because features and commands have minimum versions. A button or command that a colleague has can be absent from your editor when your extension is older than that feature's minimum. Updating the extension in VS Code's Extensions view addresses this cause.

A second cause of a missing button or command is the extension's **New Look** setting. A control may need that setting, or it may change with it. When something can't be found, check both possibilities: whether the control requires **New Look**, and whether it differs under that setting. Update the extension as well, since the setting and the version are separate checks.

Updating is also the general opening move whenever the extension isn't working. The first troubleshooting step has two parts:

1. Update the extension in the Extensions view.
2. Open the Command Palette, using `Cmd+Shift+P` on a Mac or `Ctrl+Shift+P` on Windows and Linux, and run **Developer: Reload Window**.

The order is update first, then reload the window.